# Where legacy Cowork sessions run on Team and Enterprise plans

Legacy Cowork is the experience in which Claude's message box shows **Chat** and **Cowork** as separate options. On Team and Enterprise plans with this layout, sessions can run in either of two places: in the cloud or on a member's computer. This differs from the combined experience, where there are no separate options and tasks started in a conversation run in the cloud on every device.